The Cancel a Message Batch endpoint, `POST /v1/messages/batches/{message_batch_id}/cancel`, belongs to the Claude Message Batches API and may be used on a batch at any time before that batch's processing ends. The end of processing is the limit of the cancellation window. Within the window, the system may still complete in-progress requests that are non-interruptible before it finalizes the cancellation.